**`always_ask` denied a `bash` call without asking me. Is that a bug?**

*I thought this permission policy in self-hosted Claude Managed Agents meant every command gets a prompt. One was rejected outright, and it looks harmless.*

The denial is deliberate. Some invisible or control characters can hide text in a command, so under the `always_ask` permission policy the server denies a `bash` call containing them and shows no prompt.

A command that looks clean can still contain such characters. The likely culprits are Windows line endings and non-breaking spaces that were pasted in. Have the agent write any invisible or control characters in the command as escape sequences, so that the raw characters aren't part of the call.